Late in a busy month, a frontend developer finds that pull requests which used to clear with only the author now stall. The team's policy file hasn't changed.

One cause to check is spending. Her repository enforces Claude Approvals, the GitHub check that reports who still has to approve, with a policy that depends on Claude's review. When Code Review reaches its spend limit, either for the organization or for a repository, a check that needs Claude's review can stop passing.

She has two options: have the limit raised, or wait for it to reset. To edit Code Review's spend limit at **Organization settings > Usage**, someone with an Owner role opens the **Claude Code Review** row's menu under **Services** and selects **Edit spend limit**.